One login does everything on the laptop of an engineer building a ferry-timetable chatbot: prompt experiments all week and an occasional organization-administration task. Since adding admin rights, she has been carrying them into every experiment.

In Anthropic's `ant` command-line tool, a profile is a saved login, and the OAuth scopes (permissions) requested at `ant auth login` persist on it and ride on every token that it mints. Privileged work therefore belongs on a dedicated profile such as `admin`, with day-to-day Claude API inference on an unprivileged one such as `default`. Either `--profile` or `ANTHROPIC_PROFILE` picks one:

```sh
ant --profile default models list
ANTHROPIC_PROFILE=default ant models list
```

An exported `ANTHROPIC_API_KEY` or `ANTHROPIC_AUTH_TOKEN` overrides every profile, except, from `ant` 2.17.0, one passed with `--profile`.